Complete lockdown, on Claude Platform on AWS, extends the creation-only Deny on `CreateFile` and `CreateBatchInference` with seven more IAM actions: three for files and four for batches. It is meant for a workspace that must never hold files or batches.

```json
{
  "Version": "2012-10-17",
  "Statement": [
    {
      "Effect": "Deny",
      "Action": [
        "aws-external-anthropic:CreateBatchInference",
        "aws-external-anthropic:CreateFile",
        "aws-external-anthropic:GetFile",
        "aws-external-anthropic:ListFiles",
        "aws-external-anthropic:DeleteFile",
        "aws-external-anthropic:GetBatchInference",
        "aws-external-anthropic:ListBatchInferences",
        "aws-external-anthropic:CancelBatchInference",
        "aws-external-anthropic:DeleteBatchInference"
      ],
      "Resource": "arn:aws:aws-external-anthropic:us-west-2:123456789012:workspace/wrkspc_01AbCdEf23GhIj"
    }
  ]
}
```

Being Deny-only, this policy grants nothing and must be attached alongside an Allow policy.